**Pausing the connection while a tab is hidden**

Caleb's web app lets warehouse supervisors talk to an agent from a browser tab that stays open all shift. He wants to drop the live connection when the tab is hidden. His first attempt ended the whole conversation and started a new one on return.

The browser SDK of the Claude Agent SDK for TypeScript (`@anthropic-ai/claude-agent-sdk/browser`) gained two functions for this in version 0.3.304. `suspendSseStream(query)` closes a query's event stream, and `resumeSseStream(query)` reopens it later. The query itself does not end.

```ts
suspendSseStream(query); // tab hidden: close the event stream
resumeSseStream(query);  // tab visible again: reopen it
```

Both take the query whose stream is affected. Caleb keeps the same query object for the whole shift and calls the first function when the tab is hidden and the second when it returns. These functions were added to the browser SDK specifically.